Two identical notifications arrive in a team's chat each time a hosted Claude Code session does its work. The DevOps engineer who set things up had copied the notification rule into both the server's configuration and the repository, counting on the duplicate being dropped.

That assumption no longer holds on the self-hosted runner. Claude Code 2.1.345 (December 10, 2026) changed background hooks in the host's `settings.json` to run even if a project lists the same hook. A hook listed in both places can run twice, which matches the doubled messages. The fix is to list the hook in one place. The engineer should pick either the host's `settings.json` or the project, delete the other copy, and check the remaining background hooks for the same duplication.